The Sign in with Claude beta is available on five Claude plans: Free, Pro, Max, Ultra and Team. Anthropic gave this list when it announced the feature on December 16, 2026. Users on these plans can sign up for or sign in to supported plugins, which connect Claude to apps and tools, using their Claude account.